**Continuing a session that an oversized message stopped**

Work halted by a too-long message in the Python Claude Agent SDK can be continued rather than redone. Two things are needed: a higher `max_buffer_size` than the one that produced the `CLIJSONDecodeError`, such as `64 * 1024 * 1024`, and the ID of the interrupted session. The init `SystemMessage` carries that ID in `data["session_id"]`. With any open client disconnected, create a fresh `ClaudeSDKClient` or call `query()` again using the higher limit, passing the ID as the value of `resume`.